**What to check before calling a hosted server finished**

A QA analyst on a logistics software team is handed a newly hosted tool server and asked whether it "works in Claude." The developer's only evidence is a few `curl` requests that returned correct JSON. She wants a short checklist that reflects what people in a chat will experience.

She should test the MCP server, the program that gives Claude its tools, in Claude as a custom connector, meaning the server added by URL to a Claude account. That test covers three things:

1. **The connection:** Claude can reach the server.
2. **The tool list:** the tools the developer wrote show up.
3. **A real call from a chat:** Claude actually invokes a tool in a conversation.

The server must be reachable over the internet, because for connectors added by URL on claude.ai, in the desktop and mobile apps, or in Cowork, Claude connects from Anthropic's infrastructure.